**I'm new to Claude Code hooks. If I set `"onFailure": "block"` and my script just echoes some ordinary text, does that count as failing? What if it's slow?**

Ordinary text is safe: plain-text stdout from a command hook isn't a failure. Bad JSON is different. When the hook's JSON output can't be parsed, or parses but fails schema validation, Claude Code treats it as invalid output, and that is a failure.

Slowness matters once the hook reaches its `timeout`, the field that limits how long it can run. Hitting that limit is a failure as well. On `PreToolUse`, `"block"` then stops the tool call, although timeouts on that event work differently if you use Code Mode. The `onFailure` field needs Claude Code v2.1.295 or later (v2.1.328 or later for `mcp_tool` hooks).